`pincode_updated` and `agent_joined` are the two Zoom Cobrowse SDK session events that the customer page handles in the Zoom plugin's customer support co-browsing guide (anthropics/knowledge-work-plugins). The first delivers `payload.pincode`, the PIN that the customer shares with the support agent, and the page displays it. The second prompts a notice that the agent is now viewing the customer's screen. `session` is the object passed to the `ZoomCobrowseSDK.init` callback.

```javascript
session.on("pincode_updated", (payload) => {
  document.getElementById("pin-code").innerText = payload.pincode;
  document.getElementById("pin-display").style.display = "block";
});

session.on("agent_joined", () => {
  console.log("Support agent connected");
  showNotification("Agent is now viewing your screen");
});
```